**I've got permission settings in a few places. Which one wins when I open a new Claude Code conversation in VS Code?**

The Claude Code VS Code extension checks four things in order and uses the first that applies:

1. The `claudeCode.initialPermissionMode` VS Code setting.
2. Your last choice in the mode indicator, provided it was Manual, Accept edits, or Auto.
3. `permissions.defaultMode` from managed settings or `~/.claude/settings.json`.
4. The built-in default for your plan, provider, and organization settings.

Plan and Bypass permissions don't carry over: choosing either in the indicator affects only the current conversation. Steps 3 and 4 are skipped when `claudeCode.claudeProcessWrapper` is set, so the conversation opens in Manual unless step 1 or 2 supplies a mode. Before Claude Code v2.1.283, step 3 applied only on Pro, Max, Ultra, and Team plans in sessions that fetch feature flags.